**Two questions the 2026-10-08 run cannot answer**

Whether a policy-forbidden return gets refused end to end was never exercised on 2026-10-08, since no eval task attempted one; the proof for the refusal lies in a unit test within the fold's diff. Whether the returns skill is worth keeping is also unknown from that run, because the with-and-without-skill check went unfinished. Both gaps concern the returns fold of the Tamberwick Home support desk, including the refusal inside `create_return`, in the single-agent-loop-kit example run (`anthropics/single-agent-loop-kit`).